**Ending a research agent's run with fixed fields**

Take an agent on the Claude API that investigates an invoice discrepancy and must report a cause and an amount. Describing that format in the prompt helps, yet a tighter shape is available to agents. The developer writes the wanted result as a tool schema and has the model deliver its conclusion by calling that tool. No other output shape constrains an agent as closely as this tool for submitting the final answer, and fewer written tokens mean a shorter time to finish.